The observability setup at a satellite imagery startup grew piece by piece. Someone attached extra headers to model calls, someone else sent traces to a dashboard, and an environment variable about logs has sat in the deployment since the first install. Nobody has reviewed the three together.

An upgrade to self-hosted Claude Managed Agents 0.20.0 is the time to do so. A deployment that has any one of these should check its headers and telemetry before the maintenance window:

* `inference.headers`
* exported traces
* `OTEL_LOGS_EXPORTER`

Without that check, three failures are possible. The server might not start. It might export its log. Or its MCP calls and model calls might be rejected, which would stop the image-analysis agents from reaching their tools or the model.